A customer-managed key (CMEK) is a key from your own key management service that Anthropic uses to encrypt your data, and it is attached workspace by workspace in the Claude Console. Three workspaces that should use the key therefore need the attachment done three times. The role required is Organization Admin. Claude Models on Google Cloud (Anthropic managed) is an exception, where `roles/claude.admin` is needed in its place.